# Different CVP tiers for different parts of a company

After an acquisition, Farid oversees two separate Claude organizations. The parent company has a red team and a group of defenders, and the subsidiary has only defenders. He hopes a single approval can be stretched across all of them.

The Cyber Verification Program (CVP), which adjusts Claude's cyber safeguards by access tier, does let different parts of a company hold different tiers. However, each Claude organization needs its own application, so Farid has to apply separately for the parent and the subsidiary.

Inside one organization, the way to divide access depends on the product:

- **Claude Console:** programs are assigned by workspace.
- **Claude Enterprise:** programs are assigned by role.
- **Team plans:** access can't be split between users.

If the parent runs on Claude Enterprise, its red team and its defenders can sit in different roles with different tiers.